A salesperson who needs to walk into the weekly pipeline meeting knowing which deals are in trouble, and why, can hand that preparation to Claude Cowork. The output is a score for each open opportunity, a list of at-risk deals with explanations, and a written review document for the meeting. Claude Academy teaches this workflow under the title "Pipeline reviews," in its Sales category.